**Q: We already run a backend for our Zoom App. Which sync approach fits Collaborate mode, and what does the client send?**

Server relay with Socket.io is the pattern that the Zoom plugin's Collaborate mode guide (in Anthropic's `knowledge-work-plugins` repository) recommends for apps with a backend. The server is the source of truth. In the guide's example, the frontend emits `join-room` with the meeting UUID as `roomId`, emits `state-update` events carrying `{ key, value }`, and applies incoming ones:

```javascript
const socket = io('https://your-server.com');
const meetingUUID = await zoomSdk.getMeetingUUID();

socket.emit('join-room', { roomId: meetingUUID.meetingUUID });

function updateState(key, value) {
  socket.emit('state-update', { key, value });
}

socket.on('state-update', ({ key, value }) => {
  applyStateChange(key, value);
});
```

`getMeetingUUID()` returns an object, so the ID is read from its `meetingUUID` property.